Many operations on Zoom users require admin-only scopes, so a developer managing users through the Zoom REST API has to account for that requirement. The warning appears among the pitfalls in a doc whose tasks are listing, creating, updating, and deactivating or deleting users. That doc is the user management example in the rest-api skill of the Zoom plugin, a partner-built Claude plugin in Anthropic's knowledge-work-plugins repository.